A plant IT administrator wants to understand how the assistant finds her factory's own details before it starts on a failed machine. She is reading the instructions to see what runs first and from where.

In Claude for Manufacturing, the breakdown-diagnosis skill tells Claude to find the plant setup first. Claude runs this command from the task's own folder and must never `cd` into the plugin:

```
python3 -I <this skill's folder>/../../shared/scripts/plant_setup.py find
```

The placeholder stands for the folder that holds the skill. Claude then does the `setup_page_first` step, reads the profile at `profile_path`, and reads any rate at `rates_path`. The skill says to do this per `../../shared/replies.md`. Its table of inputs, such as maintenance history and sensor data, comes after this instruction.